**Q: Our company runs everything on Google Cloud. Is there a way to use Claude there that Google itself runs?**

Yes. The offering is named Claude Models on Google Cloud (Google managed). Google operates it, and it is part of Google Cloud's Agent Platform. You can call Claude on it in two ways: through the Anthropic SDK, or with raw HTTP requests sent by cURL.

Pay attention to the "(Google managed)" part of the name. Claude is available through two Google Cloud offerings, and this is only one of them. Before you follow any setup steps, confirm which of the two you use, so that the instructions match your offering.